Freeing expert judgment for the calls that matter is the purpose one certification platform gives for pairing AI agents with human verifiers. The agents review every data point while working beside those verifiers. This account comes from the Claude marketplace listing of Isometric, which presents itself as the industrial economy's agentic certification platform.